With no pauses, the 5-minute prompt cache beat the 1-hour cache, and with 10% of turns paused it lost, so the two cross somewhere in between. Anthropic's 20-issue triage job, run August 23 and 26, 2026 with `max_tokens` at 4,096 and priced at list from each response's `usage` fields, located the crossing at 3.1% of turns paused. That share is the break-even between the two cache durations as measured on Claude Fable 5.1.